# Questions before launching an agent team in Claude Code

**Why does a team use more tokens than one session?**
An agent team spawns several Claude Code instances, known as teammates, and each one holds a context window of its own. Usage rises with how many teammates are active and how long each runs, which is why teams should be kept small.

**Which model should teammates run?**
Sonnet, because it balances capability and cost for coordination tasks.

**How much belongs in the spawn prompt?**
Keep the spawn prompt, the instructions a teammate starts with, focused. CLAUDE.md, MCP servers, and skills load for teammates automatically, while every line of the spawn prompt is added to the teammate's context from the start.

**Can project background live somewhere else?**
A skill can carry domain knowledge so that Claude need not explore. A "codebase-overview" skill covering architecture, key directories, and naming conventions delivers that context as soon as Claude invokes it, saving the tokens that reading multiple files would take.

**Do MCP servers put all their tool definitions into context?**
Not by default. Claude Code defers MCP tool definitions, so context holds only tool names and server instructions until Claude uses a particular tool. Running `/mcp` shows the configured servers, and any that are not in active use can be disabled.

**What about subagents?**
Subagents, helpers to which Claude delegates work in a separate context, have their own model consideration. Those that inherit the session's model move to Opus when the session does. Specify `model: haiku` in the subagent configuration for simple tasks.